Model support for server-side compaction, the Claude API feature that automatically summarizes earlier conversation on the server so it can run past the context window limit, covers two groups: Claude 4.6 and later models, and Claude Mythos Preview. On both, the feature is in beta. Check that the model your application calls belongs to one of these groups before planning around compaction for long conversations.